**Claude 5-series support for tool definitions**

Tool definitions, supplied through the Claude API's `tools` parameter, are supported on these thirteen Claude 5-series models:

| Family | Model IDs |
| --- | --- |
| Opus | `claude-opus-5-6`, `claude-opus-5-5`, `claude-opus-5` |
| Sonnet | `claude-sonnet-5-6`, `claude-sonnet-5-5`, `claude-sonnet-5` |
| Haiku | `claude-haiku-5-5` |
| Fable | `claude-fable-5-2`, `claude-fable-5-1`, `claude-fable-5` |
| Mythos | `claude-mythos-5-2`, `claude-mythos-5-1`, `claude-mythos-5` |

Defining tools is a stable feature of Claude Platform.